Leaving the office on Friday, a quantitative analyst named Ruben wants to hand Claude a theorem to prove and come back Monday, without finding that it stalled on a clarifying question or ran numerical experiments instead.

The solo skill of the math-proof plugin is written for that. It tells Claude to work unattended and never stop to ask, because there is no one to answer questions. It also frames the job as a pure reasoning task, with no web access and no code execution. The shell is used for nothing but three commands: `mkdir` to create the run directory, `cp` to copy a problem file into it, and `cmp` to compare problem files. Since Claude is told not to ask, Ruben gives the problem stated in full when he runs `/math-proof:solo`.